**Q: We hired someone today and bought a Premium seat on Claude Team, but our API credit balance didn't budge. Shouldn't there be another $100?**

Not yet. Seats you add count from the next billing month's credit, since each month's pooled Claude API credit is based on the seats on the plan when that billing month starts. A team with three Standard and two Premium seats gets $260 USD; adding a Premium seat makes the following month's credit $360 USD.

Removals are delayed as well. A seat you remove stays on the plan until the plan renews, so the credit might be lower after that. In both directions the pool stays capped at $500 USD, and seats beyond that amount add nothing.